**Handoff note: credentials for the nightly Claude Code metrics job**

You are inheriting a scheduled job that calls `https://api.anthropic.com/v1/organizations/usage_report/claude_code`. That endpoint is part of the Claude Code Analytics Admin API, and we use it to follow Claude Code usage, productivity metrics and developer activity across the organization. Read this before you replace the secret it runs with.

*What the job may authenticate with.* The endpoint sits inside the Admin API, so it needs Admin API credentials. These are accepted:

- a Console Admin API key
- an access token that has the `org:admin` scope
- a personal key or a service account key, provided that its scope is the organization

*What it may not use.* Every key limited to one workspace is ruled out, and workspace keys fall in that group. Before borrowing a key from an application team, find out its scope.

*If you move to a service account key.* A personal or service account key has no permissions of its own. It can do what its user or service account is permitted to do, so review that account's permissions as well as the key's scope. The same applies if you test with your own personal key.

*Leave the User-Agent header in.* The job sends a header in this form:

```text
User-Agent: YourApp/1.0.0 (https://example.com)
```

Setting it is recommended for anyone building an integration, because it helps Anthropic understand usage patterns. It identifies our application and is separate from authentication. Update the version number when you ship a new release of the job.